**How do I send something to one of my other projects, and where does the answer show up?**

Write it in plain language in the project conversation of your Claude Code project (Projects is in public beta): say what to send and name the project it's for. For example:

- "Tell my Payments API project that the v2 endpoint is live"
- "Ask my Docs site project which pages still mention the old endpoint"

If Claude in the receiving project replies, you see that reply in the conversation where you sent the message. On your first message to a project, Claude asks before sending. This works on Pro, Max, and Ultra plans. On Team and Enterprise plans, an Owner must first turn on **Messages between projects**.